Under SEP-1034, a Model Context Protocol (MCP) proposal created on 2025-07-22, support for default values in elicitation schemas is something that each client can take up at its own pace. Elicitation lets a server ask a user for information on demand, and the optional `default` field suggests a value for a form field. Clients that don't understand defaults ignore them. In the proposal's normative wording, clients that support defaults SHOULD pre-populate form fields, and clients that don't MAY ignore the field entirely. The SEP is Final and historical, so the current specification is authoritative.